`url_not_allowed` is the failure that each web tool call returns when the allow-lists on a roster agent's path are disjoint in a multiagent Claude Managed Agents session. Allow-lists intersect, so lists with no overlap leave nothing reachable. `web_search` or `web_fetch` still appears as an available tool, and its description informs the model of the situation. The preventive measure is to keep the `allowed_domains` of each roster agent (an agent the coordinator can call) inside the coordinator's.